Server tools narrow how a fallback credit token can be redeemed. Fallback credit is the Claude Messages API beta that cuts the cost of retrying a refused request on another model. When server tools have already run and the refusal's `fallback_has_prefill_claim` is `true`, the token works only on a retry that continues the partial response, meaning the refused `content` is added as one assistant message at the end. A retry that doesn't continue the response can run those tools again and bill them again.